**Q: `ai-readiness` workflow, start to finish?**

Five steps make up the workflow of the `ai-readiness` private-equity skill in Anthropic's anthropics/financial-services repository:

1. **Connect to portfolio data**, after asking the user where the materials live.
2. **Run a per-company scan**, which applies three gate questions and picks out each company's top leverage points.
3. **Rank across the portfolio**, putting every opportunity from every company into one list.
4. **Find the replays**, meaning successful plays that can be run at more than one company.
5. **Produce the output**, a single page for the operating partner, structured for a portfolio review.